**Reducing the risk from a compromised Claude API key with a schedule**

Every 90 days is one example of how often a team might replace the keys that it uses for the Claude API. On each occasion the team creates new keys and deactivates the ones that they replace. The 90-day figure is an illustration, and the recommendation itself is to keep a consistent schedule, so that the risk is smaller should a key be compromised. This routine is known as rotating API keys.